**How long cached representations last**

The cache TTL (time to live) sets the lifetime: once it expires, Anthropic promptly deletes the cryptographic hashes and KV cache representations that were held in memory for a Claude Messages API request. The feature never stores the prompt text or the model's output. A request that uses it therefore remains fully eligible under zero data retention (ZDR) and HIPAA readiness. This is how prompt caching handles data; the related cache diagnostics option (`diagnostics`) is rated separately and isn't HIPAA eligible.